**`ANTHROPIC_BASE_URL` and what Claude Code sends to it**

`ANTHROPIC_BASE_URL` points Claude Code at an LLM gateway, a proxy that sits between the client and the model provider. Claude Code regards whatever answers at that address as an Anthropic-format endpoint, so the gateway receives the beta headers and request body fields that would go to `api.anthropic.com`. One exception applies: a small set of diagnostics and defaults is reserved for direct connections and is not sent. The contents of that reserved set change from release to release, so gateway operators should not build logic that relies on them.